**Q: After moving to Claude Code 2.0.67, Opus 4.5 seems to be thinking without my asking it to. Where do I change that? And while I'm here, my permissions list is long. Can I search it?**

Claude Code 2.0.67 enabled thinking mode by default for Opus 4.5, which explains what you are seeing. The same release moved thinking mode configuration to `/config`, so that command is where you adjust it.

As for your rules, 2.0.67 added search to the `/permissions` command. Open `/permissions` and press the `/` key to filter the rules by tool name.